**Q: A customer asked about data retention and three of us remember the rule differently. What's a good way to get the real policy out of Claude Tag?**

Ask in the Slack channel where the question came up, and request the document along with the policy:

```text
@Claude what's our policy on data retention, and which doc says so?
```

The second half of that prompt matters. Asking for the doc keeps the answer checkable, since you can open what Claude read instead of relying on anyone's recollection. Claude replies in the thread. If the policy lives in Google Drive, Notion or Confluence, the channel needs a "Knowledge and docs" connection to that tool before Claude can search it.